**Q: First time running the Claude Cookbook's Skills intro notebook. What setup do I need? I'm on Windows, my coworker's on a Mac.**

The "Introduction to Claude Skills" notebook (October 14, 2025) runs in a Python virtual environment, and only the activation command is given separately per system:

```bash
cd /path/to/claude-cookbooks/skills
python -m venv venv
source venv/bin/activate   # macOS/Linux
venv\Scripts\activate      # Windows
pip install -r requirements.txt
cp .env.example .env
```

Run just the activation line for your system. Edit `.env` and add your `ANTHROPIC_API_KEY`. You also need to select the venv as the notebook's kernel. In VSCode, click the kernel picker, select "Python Environments..." and choose the `./venv/bin/python` interpreter. In Jupyter, use Kernel → Change Kernel and pick the kernel matching your venv. This setup is needed the first time only.